The whats-due skill belongs to the Studytote plugin for Claude. As described in the plugin's listing in the Claude plugin marketplace, it shows a student what homework, assignments, quizzes and exams are due soon across all their courses, and it indicates what to start first. The skill is meant for requests such as "what's due" or "what homework do I have".